**Claude Desktop v6.6395.0 and v6.6395.1**

Claude Desktop v6.6395.0 was released on 2026-11-17, and v6.6395.1 followed on 2026-11-18. Each of them bundled Claude Code version 2.1.326. For administrators of SSH hosts, both releases supported SSH host launcher contract 1, for sessions, and contract 2, for plugin commands. The second release, v6.6395.1, brought no user-facing changes in General, Code, Cowork or third-party (3P) deployments.